**Q: What kinds of content can show up in the opening user message of a deployment when I read it with Terraform?**

Three kinds: documents, images and text. In the Anthropic Terraform provider's `anthropic_beta_deployments` data source, `items.initial_events.user_message.content` is an array of content blocks for the user message, and its nested block types are `document`, `image` and `text`. The user message is part of `initial_events`, the events sent to each session immediately after creation.

A `document` block has `context`, `source` and `title` attributes. An `image` block has a `source` attribute, and a `text` block has a `text` string with the text content. All of these are read-only in the data source.